**Q: Trying to set `defer_loading` once at the top of my browser use entry in the Claude API `tools` array. Is that the right spot? And what should I name the entry?**

The entry takes no name, and `defer_loading` belongs on the individual members. Browser use, like computer use, is a client toolset: a single entry in `tools`, with no `name`, that declares a fixed set of member tools.

The optional properties are split across two levels:

- `cache_control` and `allowed_callers` are accepted on the toolset entry itself.
- `defer_loading` is set for each member tool.

A standalone tool definition differs, because it can carry all three of those properties directly. For a toolset, move `defer_loading` to the member level.